**Q: I thought `/autocompact` in Claude Code was a single global setting. I set the window, switched models, and my value didn't carry over. Is that a bug?**

That's the intended behavior. Claude Code 2.1.288, released October 2, 2026, changed `/autocompact` to save the auto-compact window per model. Each model keeps its own setting when you switch.

The window you chose was stored for the model you were using at the time, and it stays with that model when you switch back to it. If you want a particular window on the second model too, switch to that model and run `/autocompact` there. Treating it as one shared value across models doesn't match how version 2.1.288 saves it.